# Test plan: fixtures for a Claude Messages API response handler

A handler that consumes Claude Messages API responses can be tested with saved JSON fixtures. Each fixture starts from the shape of a successful response: `id` (such as `"msg_01234"`), `"type": "message"`, `"role": "assistant"`, a `content` array of blocks, `stop_reason` (why Claude stopped generating), `stop_sequence`, `stop_details`, and `usage` with `input_tokens` and `output_tokens`. The baseline fixture sets `stop_reason` to `"end_turn"` and leaves `stop_sequence` and `stop_details` as `null`.

The variants below change `stop_reason`. Apart from the `server_timeout` row, they model requests without Resumable Messages, a beta feature that has its own handling for several of these values.

| Fixture | Situation it models | What the test asserts |
| --- | --- | --- |
| `max_tokens` | Output ran into the request's `max_tokens` limit. | The handler raises the limit or continues the response. |
| `model_context_window_exceeded` | The response used up the model's context window. | The output is flagged as truncated. |
| `tool_use` | Claude called a tool. | The tool runs and its result goes back to Claude. |
| `tool_use`, server tool call lacking a result block | A server tool call is unfinished. | The handler expects the call to complete in a later response. |
| `pause_turn` | A server-tool loop reached its iteration limit. | The assistant content is sent back so the work continues. |
| `server_timeout` (beta) | The API ended a request with Resumable Messages enabled, at or before its server timeout. | The output is flagged as truncated, and the turn resumes if `stop_details.resumption` has the type `available`. |
| `schema_enforcement_failed` | Rarely, output fails to match the schema. | The response is thrown away. |

Give the last fixture a tool call in its `content`, then assert that no tool was executed, since tool calls from such a response must not run.